**When `NUDGE_TURN` should exceed its default**

`NUDGE_TURN`, the client-side constant that chooses the assistant turn before which an executor model is reminded to call its advisor (Claude's advisor tool, beta), defaults to 2. Two cases justify a later value. Where simple and complex tasks share a workload, consider 3, which lets two-turn tasks finish before any reminder is sent. Where the executor already consults the advisor reliably, typically beginning at some turn N, choose a number greater than N.